**What does "the log only ever grows" buy me in practice once I've verified a checkpoint?**

It fixes the past. A checkpoint is the signed statement that commits to every entry so far in your organization's Access Transparency log (beta). New entries can only be appended, so an event cannot be inserted into history you have already verified.

Verification against a checkpoint you hold fails in these cases:

- an event committed to the log is later deleted there
- a committed event is later rewritten there
- you are served a different history from the one you were served before

All of these checks run against a checkpoint that you kept, so save it between runs. The log is read through the Compliance API.